**`oidc.allowed_email_domains` (Claude apps gateway)**

`allowed_email_domains` is an optional field in the `oidc` block of `gateway.yaml`. With it set, the Claude apps gateway rejects any id_token, the OpenID Connect token that identifies the signed-in user, whose email isn't in one of the listed domains. The comparison is case-insensitive. The field serves as defense-in-depth against a misconfigured multi-tenant identity provider. A separate check applies whether or not the field is set: an id_token whose `email_verified` claim is explicitly `false` is rejected.

```yaml
oidc:
  allowed_email_domains: [example.com]
```